On call late one evening, a support engineer finds "Signaling handshake failed: 8" in the logs of a Zoom meeting bot and needs to know what the number means. The manual WebSocket example in the Zoom plugin's RTMS skill (anthropics/knowledge-work-plugins) lists Zoom RTMS status codes, and 8 is STATUS_DUPLICATE_SIGNAL_REQUEST, a duplicate signaling connection. Its counterpart on the data side is 16, STATUS_DUPLICATE_MEDIA_DATA_CONNECTION, a duplicate media connection.

The example treats `msg.status_code === 0`, STATUS_OK, as success. Among the failures, 3 is STATUS_INVALID_SIGNATURE, 40 is STATUS_INVALID_RTMS_SESSION_ID, and 43 is STATUS_INVALID_MEDIA_TRANSCRIPT_SROUCE_LANGUAGE (spelled that way), an invalid transcript source language. These six codes are not the complete list. For any other number, the example points to the Data Types reference.